`response.content.filter` selects the driver's calls in a TypeScript loop that runs Claude's beta browser toolset without the tool runner. Its predicate is a type guard for `Anthropic.Beta.BetaToolUseBlock`, and it compares two names that are spelled differently: `toolset_name` on the block, `toolsetName` on the driver, the object that operates the browser.

```typescript
const calls = response.content.filter(
  (block): block is Anthropic.Beta.BetaToolUseBlock =>
    block.type === "tool_use" && block.toolset_name === browser.toolsetName
);
```